**An approved socat starts Claude Science but doesn't give it a network**

A Linux user without administrator rights can approve a personal copy of socat so that the retired Claude Science desktop app launches. The gain is partial: Claude's code stays offline, and setting up environments ends in `Package downloads are being blocked by network policy` until socat sits in a system folder. A system-wide install solves it, for example on Arch:

```bash
sudo pacman -S curl bubblewrap socat
```

With no system copy and none approved, a socat on PATH isn't found, and `claude-science serve` stops with `Sandbox unavailable: socat is required for Linux sandbox networking`.